**SDK exception types as the failure signal for the Claude API**

The SDK exception types, such as `anthropic.BadRequestError` in Python or `AnthropicBadRequestException` in C#, identify a failed Claude API request by its HTTP status code. Each status maps to a specific class in the Anthropic Python, TypeScript, Ruby, Java, C# and PHP SDKs. Code should always branch on these classes and never on the wording of the error message. The Go SDK differs: it returns one `*anthropic.Error` for all non-2xx responses, and code branches on its `StatusCode`.

```python
try:
    msg = client.messages.create(...)
except anthropic.BadRequestError as e:  # 400
    ...
```